Few people would let a new colleague rummage through every file they have, yet pointing Claude at Documents, Downloads or Desktop in Claude Cowork amounts to the same thing. Those locations are catch-alls that hold far more than a single task requires. The safer setup takes three steps: make a new folder for the work, move or copy the needed files into it, and direct Claude there. That folder is the dedicated working folder recommended for Cowork.